A freedom-to-operate triage depends on who is asking and how their practice is set up. Lawyers and non-lawyers get different work-product headers, and the role also governs the non-lawyer gate. Registration and enforcement locations feed a defensive-portfolio cross-check and jurisdiction defaults. The outside counsel roster names the patent counsel for routing, and connected integrations determine which searches are possible. Decision posture is read too, though "does not infringe" is a conclusion the triage never reaches. Claude collects all of this from `~/.claude/plugins/config/claude-for-legal/ip-legal/CLAUDE.md` before starting, as directed by the `fto-triage` skill in Anthropic's claude-for-legal ip-legal plugin.